# On-call runbook: three thinking errors from the Claude API

Use this runbook when Claude API requests start failing with a 400 `invalid_request_error` that quotes a thinking setting. The `thinking` field selects a mode through its `type` value, and models differ in which values they accept. Match the logged message to an entry below.

**Log line:** `"thinking.type.enabled" is not supported for this model. Use "thinking.type.adaptive" and "output_config.effort" to control thinking behavior.`

The request asked for extended thinking on a Claude 4.7 or later model. Those models have no extended thinking support. Switch to adaptive thinking:

```json
{"thinking": {"type": "adaptive"}}
```

**Log line:** `adaptive thinking is not supported on this model`

This is the reverse mismatch. The request sent `"adaptive"` to a model that supports only extended thinking, meaning Claude 4.5 or an earlier model. Send the extended form, replacing `N` with your token budget:

```text
thinking: {"type": "enabled", "budget_tokens": N}
```

**Log line:** `"thinking.type.disabled" is not supported for this model. Use "thinking.type.adaptive" and to minimize thinking, set "output_config.effort" to "low".`

The model keeps thinking on at all times, so `"disabled"` is refused. Delete the `thinking` field from the request (it is spelled `Thinking` in the C# and Go SDKs), and the model runs with adaptive thinking. If the field was there to save money or time, reduce the effort level instead. The message itself points to `low` as the setting that minimizes thinking.

For the first two entries, check whether a deploy changed the model without changing the thinking configuration. A value that is correct for Claude 4.5 fails on Claude 4.7, and the value that is correct for Claude 4.7 fails on Claude 4.5.